A property-management company asks its developer for two Claude agents. One looks up current online listings for comparable flats. The other is described only as "a helper for whatever the office needs." The developer is tempted to give both internet access, just in case.

In Claude Managed Agents (beta), `web_fetch` and `web_search` should have `enabled` set to true only when the job as described needs the web. The listings agent qualifies because its task is to look things up online. The office helper is general-purpose and open-ended, so its web tools stay off, and the developer tells the company how to switch them on.

With the PHP SDK (1.0.0 or later), the listings agent passes these entries as its toolset's `configs`:

```php
use Anthropic\Beta\Agents\BetaManagedAgentsWebFetchToolConfigParams;
use Anthropic\Beta\Agents\BetaManagedAgentsWebSearchToolConfigParams;

$configs = [
    BetaManagedAgentsWebFetchToolConfigParams::with(enabled: true),
    BetaManagedAgentsWebSearchToolConfigParams::with(enabled: true),
];
```

The office helper uses the same entries with `enabled: false`.